A new hire joins a team building an aquarium-care app for visionOS 27 and learns best by running something that already works, then stepping through it. The team's own Claude integration is half finished, so it makes a poor starting point.

Claude for Foundation Models, the beta Swift package that makes Claude usable through Apple's `LanguageModelSession`, has a runnable example. It lives in the GitHub repository at https://github.com/anthropics/ClaudeForFoundationModels, which also holds the package's source and its issue tracker. The new hire can run the example, read the source behind it, and look through the issues in one place. Working with the package takes Xcode 27 (beta) and one of the OS 27 betas. The same repository supplies the dependency:

```swift
dependencies: [
  .package(url: "https://github.com/anthropics/ClaudeForFoundationModels.git", from: "0.1.0")
]
```